**Add an agent** is the Keycloak procedure that creates a user for an agent or subagent of a self-hosted Claude Managed Agents deployment. During setup, the administrator runs it for every existing one, using the ID and scopes that the operator provides. For new agents and subagents, it is repeated after the operator has set up their server. Before that point, the deployment can refuse to save an agent that names the MCP server.